OpenTelemetry can be used to monitor Claude Cowork activity. Claude Cowork is Anthropic's product for collaborating with Claude on shared workspaces and long-running tasks, and OpenTelemetry is the monitoring option named for it in the Claude Help Center. What gets monitored in this arrangement is the activity that takes place in Cowork.